An engineering manager at a ride-sharing company is about to enable automated help for failing checks and merge conflicts on his busiest repository. Hundreds of pull requests pass through it, and he wants to know whether spending stops at some built-in ceiling.

The agent he has in mind is PR Steward, part of Claude Ship and released in public beta on November 23, 2026. Anthropic states that PR Steward has no spend limit of its own until the organization sets one. The Claude Ship agents are billed on tokens through usage credits, apart from the plan's included usage. Turning off usage credits is no substitute for a cap, because it doesn't stop an agent that's on. If the manager wants a ceiling on PR Steward, his organization has to set a spend limit for it.